`/proactive` became an alias for `/loop` in Claude Code 2.1.105, so either name invokes the same slash command. The `/doctor` command was improved in that release as well. Its layout gained status icons, and pressing `f` has Claude fix the issues that `/doctor` has reported.